**Recipe: two small Python helpers for async tool results (Claude Messages API)**

An application that uses async tools answers a slow custom tool call early and sends more results for it later, so it builds `tool_result` blocks in several places. Two helpers cover every case. The feature works on Claude Opus 4.8 and newer models, needs no beta header of its own, and calls for a hand-written tool loop, since the SDK's tool runner doesn't support it.

```python
def running(call_id, text):
    return {"type": "tool_result", "tool_use_id": call_id,
            "content": text, "status": "running"}

def final(call_id, text):
    return {"type": "tool_result", "tool_use_id": call_id, "content": text}
```

**Why `final` is shorter.** Any `tool_result` without `status: "running"` ends its call. Leaving the field out is all that it takes.

**Reporting progress.** Call `running` a second time with the same ID and send the block later in the conversation. A late result that still says `"running"` is a progress update, and the call remains open.

**Delivering the outcome.** Suppose the test call was `toolu_01`, it already got a running result, and the model then called the wait tool as `toolu_02`. (The wait tool is what the model calls when it has nothing to do or say until a result arrives.) Once the tests finish, a single `user` message can answer both:

```python
messages.append({"role": "user", "content": [
    final("toolu_02", "A result arrived."),
    final("toolu_01", "227 passed, 1 failed: test_login"),
]})
```

The second block is two turns removed from the `tool_use` block that it answers. The reused ID `toolu_01` ties them together, so store each slow call's ID for as long as its job runs. The API doesn't report which calls are running; tracking them is the application's job.